**Our team needs a quick single-page company profile for a pitch book. Can Claude's Investment Banking plugin handle that, and is its listed example built around a specific real deal?**

Strip Profile is the use of the Investment Banking plugin for Claude that fits this need: it generates a strip profile of a company. No specific deal is involved in the example. The plugin's marketplace listing shows the prompt "Generate a one-page strip profile for Target Corp for our pitch book", in which "Target Corp" is a placeholder company name. The prompt states three things: the length (one page), the company being profiled, and where the profile is going (a pitch book). Strip profiles also appear in the listing's general description of what the plugin builds, next to deal materials, pitch decks and merger models.